**Q: If a Claude Managed Agents session goes away, will I have to upload my dataset again? I mounted it as a file resource and I'm nervous about losing it.**

The original upload survives. Mounting a file creates two copies with different lifetimes. The session-scoped copy, made when the session is created and identified by `session.resources[0].file_id`, is garbage-collected along with the session. The original, identified by `uploaded.id` from `client.beta.files.upload({ file })` in the TypeScript SDK, stays until you delete it yourself.

This also means that removing the original is your job. Once you no longer need the dataset, call `files.delete(uploaded.id)`. The session's copy needs no such call from you.